**How subfolders affect command and agent names**

*Experienced plugin author here. When the upload checks for duplicate commands, does it take the folder structure under `commands/` into account?*

Usually, yes. In a plugin uploaded through the Claude Enterprise Plugins API, a command inside a subfolder of `commands/` has that subfolder as part of its name. An agent in a subfolder of `agents/` is named the same way.

There is one exception to watch. When the manifest, `.claude-plugin/plugin.json`, names a file or a subfolder directly, the subfolder is not included in the name. Recheck for collisions whenever you add such entries.

The uniqueness rule itself is that no two commands may share a name and no two agents may share a name. An upload with such a duplicate is refused with `400`.